**Q: I've restyled my headings with the `docx` JavaScript library and plan to add a table of contents. Do the heading styles need anything extra?**

They need an `outlineLevel` in their `paragraph` settings. According to the docx-js.md tutorial in Anthropic's Resume Generator demo, this value ensures that the table of contents (TOC) works correctly, and its code comments mark it "Required for TOC". Numbering starts at zero: `outlineLevel: 0` for H1, `outlineLevel: 1` for H2, and so on.

These are the `paragraph` settings in the tutorial's overrides of the built-in "Heading1" and "Heading2" styles:

```javascript
// Heading1
paragraph: { spacing: { before: 240, after: 240 }, outlineLevel: 0 }
// Heading2
paragraph: { spacing: { before: 180, after: 180 }, outlineLevel: 1 }
```